**`hold_reason="invalid_grant"` versus `response.raise_for_status()`**

`hold_reason="invalid_grant"` is saved when the first refresh response contains `"error": "invalid_grant"`. Anthropic's Python sample for Claude Platform Linked billing (OAuth, beta) then keeps the hold that blocks resending and raises `RefreshOnHoldError`. Refusals that preserve the refresh token, meaning other `4xx` responses such as `429` or a `503` refusal, restore the original tokens and call `raise_for_status()`. Waiting and resending are the caller's job.

```python
if error_body(response).get("error") == "invalid_grant":
    save_tokens(connection_id, replace(held, hold_reason="invalid_grant"))
    raise hold_error(connection_id, "The refresh returned invalid_grant.")
if response.status_code != 200:
    save_tokens(connection_id, tokens)
    response.raise_for_status()
```

`held` is the on-hold copy of the stored `tokens`.